**`Status::RUNNING` and `requestOptions` in the Claude PHP SDK**

`Status::RUNNING`, from `Anthropic\Messages\ToolResultBlockParam\Status`, is the value of the `status` argument in `ToolResultBlockParam::with(...)` for a call that has not finished. It makes the call async on the Messages API: a second result for the same call follows later. `requestOptions` is where the PHP client receives `maxRetries`, and `WaitTool20261101::with`, from `Anthropic\Messages\WaitTool20261101`, produces the required wait tool.

```php
new Client(requestOptions: ['maxRetries' => 10])

WaitTool20261101::with(maxWaitSeconds: 600)

// argument of ToolResultBlockParam::with(...):
status: Status::RUNNING
```